**The last partial hour is missing from a usage report**

A query for hourly buckets from `2026-09-01T10:43:00Z` to `2026-09-01T15:43:00Z` returns data for 10:00 to 15:00 UTC. It gains the 43 minutes before the requested start and drops the 43 minutes after 15:00. The cause is rounding: the Usage and Cost Analytics API (beta) on Claude Platform moves each end of the range down to a UTC bucket boundary, here the hour because of `time_bucket_width=1h`. Leaving `time_bucket_width` unset doesn't avoid it, since `starting_at` and `ending_at` then round down to the hour.